**When the completion signal never comes**

An MCP client that has sent a user to an external URL cannot count on hearing back from the server, so waiting forever is not allowed, and the client SHOULD give the user a manual means of continuing. When the signal does arrive, the client is free to refresh its interface, resume the interaction, or retry on its own a request that earlier got a URL elicitation required error. The signal is `notifications/elicitation/complete`, part of URL mode elicitation in Model Context Protocol proposal SEP-1036, created 2025-07-22; later protocol changes appear in the current specification.